**Two sign-in methods: what work does each one take?**

*Scoping a ticket. Private identity provider, MCP tunnel, Claude Enterprise. What does each OAuth option involve?*

Both begin the same way: the authorization server needs its own route through the tunnel before either method can start.

With **Tunnel OAuth configuration**, an Owner then enters five values on the connector: **Issuer**, **Authorization endpoint**, **Token endpoint**, **Registration endpoint (optional)** and **Requested scopes**. Your metadata documents stay as they are.

With split metadata, you edit two documents instead, the authorization server's metadata and the MCP server's `/.well-known/oauth-protected-resource`, so that they send Claude to the route's tunnel hostname. That has a cost. Clients on your own network, such as Claude Code on a member's computer, can't sign in afterward.

Complete only the method that you choose.